**Q: AWS IAM role for `anthropic_beta_agent` in Terraform: where does the ARN go, and is there a length cap?**

It goes in `role_arn`, an optional string inside the `aws_role` block of `execution_identity`, the attribute that sets the execution principal for the agent's runs. The value is the IAM role's ARN, and it can be at most 2048 characters long. With the sample ARN from the Anthropic Terraform provider's reference for this resource, the attribute looks like this:

```terraform
execution_identity = {
  aws_role = {
    role_arn = "arn:aws:iam::123456789012:role/my-agent-runner"
  }
}
```

`role_arn` is the only attribute that `aws_role` has. The other block available under `execution_identity` is `service_account`.